**Pinning claude.ai logins to one organization in Claude Code**

An administrator who needs claude.ai logins in Claude Code tied to their organization, with that pin actually enforced, has to deploy it through managed settings. User, project, and local settings files may also contain the same key, yet enforcement comes from managed settings alone. The authentication setting involved is `forceLoginOrgUUID`.